# Decision guide: which Message Batches path and method to call

The Claude API's beta Message Batches API works with Message Batches, each of which is a batch of Message creation requests. Two of its paths each serve two purposes, and the HTTP method decides which one applies. The first question is whether the task concerns batches in general or one particular batch.

## No particular batch: `/v1/messages/batches`

**Do you want to send new work?** Use `POST /v1/messages/batches`. It creates a Message Batch by sending a batch of Message creation requests.

**Do you want to see existing batches?** Use `GET /v1/messages/batches`. The list covers all Message Batches within a Workspace, and the newest batches, by time of creation, are returned first.

## One batch: `/v1/messages/batches/{message_batch_id}`

Here `{message_batch_id}` stands for the identifier of the batch.

**Do you want to know whether the batch has finished?** Use `GET /v1/messages/batches/{message_batch_id}`, which retrieves the batch. It can be used to poll, that is, to check again and again until the batch completes. The endpoint is idempotent, so calling it several times has the same effect as calling it once.

**Do you want the batch's results?** Look at the response from that same retrieve call and make a request to its `results_url` field.

**Do you want to remove the batch?** Use `DELETE /v1/messages/batches/{message_batch_id}`, which deletes the Message Batch. Retrieval and deletion share a path, and only the method, `GET` or `DELETE`, separates them.